**So the Manatal plugin for Claude can create records other than candidates and jobs, correct?**

Correct. Alongside `create_candidate` and `create_job`, the Manatal plugin for Claude lists four more creation tools: `create_employer`, `create_organization`, `create_position` and `create_school`. As the names indicate, they create employer, organization, position and school records. That makes six tools whose names begin with `create_` on Manatal's listing in the Claude marketplace. The plugin also includes `list_industries`, a tool for listing industries, which sits with its other list tools such as `list_match_stages` and `list_candidate_tags`.